If a Claude Enterprise security team needs visibility with no ability to alter anything, the request goes to the primary owner, the only person able to create the right Enterprise Admin API key. Before handing the key over, the primary owner should know that it exposes member content once the Compliance API is enabled: session transcripts, chats, artifacts, files, and projects. The read-only scope built for this audit work is `read:org_audit`.